The Models API on Claude Platform tells code in advance which thinking-off values a model accepts. In the Anthropic Python SDK, retrieve the model, confirm that `capabilities` is present, and read the `supported` flag for each value under `capabilities.thinking.types`:

```python
client = anthropic.Anthropic()

model = client.models.retrieve("claude-haiku-5-5")

if model.capabilities:
    types = model.capabilities.thinking.types
    print("disabled:", types.disabled.supported)
    print("between_tools:", types.between_tools.supported)
```

A Messages API request that sets `thinking.type` to a value reported as `false` returns a 400 error, so the check belongs before the request is sent.